**Q: I'm a first-year teacher. What kinds of prompts would Anthropic's differentiation skill actually put in front of my below-level science students?**

The science reference of the `k12-lesson-differentiation` skill names several acceptable scaffolds. One is guiding or analysis questions that move from observation to connection to meaning: "What changed? What stayed the same? What do you think caused that?" Another is a sentence support for CER, the explanation task where students make a claim and back it with evidence: "I claim ____. My evidence is ____. This supports my claim because ____." A third is prior knowledge activation, which points back to a concept the class already figured out: "Remember when we figured out [prior concept]? How might that help explain what you're seeing now?"